Anthropic's Workload Identity Federation, abbreviated WIF, replaces static secrets in Claude API authentication with short-lived identity tokens. A workload proves who it is with an OpenID Connect (OIDC) token issued by an identity provider that its organization already operates. That provider can be AWS IAM, Google Cloud, or any standards-compliant OIDC issuer. Because the proof of identity is short-lived and comes from existing infrastructure, the team has no static secret to mint, store in CI, rotate, or leak. WIF is still only as strong as the upstream provider that signs the token.